Deletion is the part that worries a library consortium using a cataloguing assistant built on Claude Platform. It keeps its own Amazon S3 bucket and asks the vendor whether any caller allowed into a role could simply claim to be there for removal.

Enterprise Frontier Safeguards (EFS) closes that gap with an explicit Deny. In the EFS Terraform setup file, the trust policy of both the transcripts role and the review role includes:

```hcl
{
  Sid       = "OnlyNamedRolesMayRemove"
  Effect    = "Deny"
  Principal = { AWS = "*" }
  Action    = "sts:AssumeRole"
  Condition = {
    ArnNotEquals = {
      "aws:PrincipalArn" = each.value.removal_callers
    }
    StringEquals = {
      "sts:SourceIdentity" = each.value.removal_identity
    }
  }
},
```

A principal that presents the role's removal source identity is refused unless its ARN is one of that role's named removal callers. The statement is quoted from the copy published for review; the consortium runs only the **Connect storage** dialog box's file.